Fundraise Up for Organizations, a Claude marketplace plugin that links an AI assistant to an organization's fundraising data, includes ten insights tools among its 24 tools. In alphabetical order they are `get_insights_agentic_giving`, `get_insights_breakdown`, `get_insights_day_time`, `get_insights_elements`, `get_insights_fundraisers`, `get_insights_performance`, `get_insights_retention`, `get_insights_timeseries`, `get_insights_url` and `get_insights_utm`. Each of the ten names begins with `get_insights_`.